Coaches using a marathon training-plan builder get one note from Claude Opus 5.6 across a dozen lookups of past runs. The developer has already set `thinking.display` to `"updates"` and sent the beta `thinking-display-updates-2026-08-18`, and recently raised the effort level.

The display setting only reveals progress updates, the notes Claude writes between tool calls, when they exist. Claude Opus 5.6 writes fewer of them at higher effort and in long chains of calls, and this app has both. Start with the system prompt and name the moments that deserve a note. As a Python SDK argument to `client.beta.messages.create` on the Messages API:

```python
system="Give a progress update before the first tool call and at the end.",
```

A prompt can also ask for a note before each call. The feature is in beta, and Claude Opus 5.6 can still skip an update.